In the math-proof plugin's siege skill for Claude Code, the proof tail is the phase after the rounds end, when proof.md is drafted, checked and finalized. Its workers, those of the extra-query waves, the commit wave and r3_verify, take their type from the value R recorded in state.md. If a wave ran in round ESC_ROUND or later, that is R ≥ ESC_ROUND, they use `math-proof-worker-deep`. Otherwise they use `math-proof-worker`.